Mei's team spent the week moving a Java service to a newer Java version. Yesterday a teammate drafted a fresh architecture in the same workspace, and now the progress display lists different steps and uses different words. Mei wants it back on the version move.

The code-modernization plugin's live progress pane (early access in Claude Code) supports three ways of working, each with its own steps, next command and words. A **rewrite** has map, rules, brief and transform. A same-stack **uplift** has delta catalog, baseline, playbook and working copy. A **reimagine** has spec, architecture and services. The pane follows whichever way has the newest files, which is why it switched after the teammate's work. Mei can set `track` to pin one way, in her case the uplift.